After an administrator tightened folder permissions on a shared workstation, Lena's marketplace plugin vanished from Claude Code. In the `/plugin` **Errors** tab she finds `Plugin not loaded: its manifest ... was not read`, and the reason ends with `EACCES`.

That code calls for a permissions fix. Lena needs her execute permission restored on every directory leading to the manifest, the file at `.claude-plugin/plugin.json`. She works in order: first she checks the directories above the manifest, then she follows each symlink she reaches and checks the directories leading to where that link points.

A different code at the end of the reason has a different cause. `ELOOP` means a symlink points at itself or forms a loop, and `EIO` or `ESTALE` means a broken or stale network mount.